**`claude_organization_settings_updated` and its `updates` array**

In the Compliance API activity feed, returned by `GET /v1/compliance/activities`, the activity type `claude_organization_settings_updated` reports that organization settings were updated. The activity holds an `updates` array with entries describing the changed settings. An entry's `type` names the setting. Normally the entry also has `current_value`, the value after the change, and `previous_value`, the value before it. Both fields are optional and can be null.

```json
{
  "type": "claude_organization_settings_updated",
  "updates": [
    { "type": "web_search_enabled", "current_value": true, "previous_value": false }
  ]
}
```